**No second follow-up from the same response**

An app might want to send two different follow-ups to one reply from Claude and compare them. A conversation that the Claude Messages API holds on the server does not allow that, because once a response `id` has been continued it cannot be continued again. The stored conversation grows only at its end, so the app tracks the newest response `id` and passes it as `previous_message_id` on the next turn. This append-only rule is part of message threads (beta).